**Switching which model answers**

Reading the footer under a Slack reply, Gareth, head of a small research consultancy, notices which model wrote it. He'd like a different one for the whole firm, and his data team wants to choose its own for `#modeling`.

Claude Tag, the product that puts Claude in Slack channels on Team and Enterprise plans, offers the setting at two levels, both reached from `claude.ai/admin-settings/claude-tag`.

To change the default everywhere, Gareth uses **Model** at the top of the page. To change one place, he opens the **Channels** tab under **Claude's access**, selects a workspace or channel, and uses **Model** on its page. A workspace's or channel's own model replaces the one it inherits, so `#modeling` replies with the data team's choice. Gareth can confirm the result by mentioning Claude and reading the model named in the reply's footer.